`openid`, `email` and `profile` work as a base plus two additions in signing in with Claude, a Beta Service. The base is `openid`, which yields an ID token identifying the person who signed in. With `email`, that ID token also carries the person's email address. With `profile`, it carries their name. Neither addition stands alone, since each needs `openid`. A `scope` value that asks for identity, address and name together reads:

```text
openid email profile
```